**Claude for Desktop as a test host for MCP servers**

Claude for Desktop is an existing Model Context Protocol (MCP) host that you can use to test a server you have built. It should be on the latest version, which is available at https://claude.ai/download, and an existing installation should be updated before testing. Once you have added your server to `claude_desktop_config.json` and saved the file, restart Claude for Desktop.